Sampling parameters have no place in a request to Claude Sonnet 5 (`claude-sonnet-5`). Three of them are affected:

- `temperature`
- `top_p`
- `top_k`

Setting any one of these returns a 400 error. It does not take all three together; a single one is enough to make the call fail. A valid request to this model omits every parameter on the list.